Someone running operations at a growing startup wants Claude to know which tools the company uses, which teams exist and what the recurring meetings are called. She is unsure where so much background should go. The memory-management skill in Anthropic's productivity plugin puts full company context in `memory/context/company.md`, inside the `memory/` directory that serves as full storage. `CLAUDE.md`, the working-memory file that the skill keeps under about 100 lines, carries a quick reference only. The skill's made-up sample of the company file has tables for Tools & Systems, Teams and Processes, including this one:

```markdown
## Processes
| Process | What it means |
|---|---|
| Weekly sync | Monday 10am all-hands |
| Ship review | Thursday deploy approval |
```